**`handle_tool_use`: dispatch by tool name**

`handle_tool_use` receives a tool name and the `input` arguments from a Claude API `tool_use` block (Claude's request for a tool) and runs the matching code in Anthropic's Python support chatbot. For `get_quote`, the application's quote function, it unpacks the arguments and formats the premium to two decimals. Any other name raises an exception.

```python
def handle_tool_use(self, func_name, func_params):
    if func_name == "get_quote":
        premium = get_quote(**func_params)
        return f"Quote generated: ${premium:.2f} per month"

    raise Exception("An unexpected tool was used")
```